Hiding the Claude name behind a product's own branding does not change where its traffic is counted. When the users of a support chatbot send messages and the chatbot calls the Claude API, those requests reach Anthropic under the company that runs the chatbot, alongside the company's own calls. These users are called end customers. The mechanism behind this is that Anthropic ties every Claude API request to the calling organization.